# Briefing: the guardrails in the brand-style skill

Brand-style is the skill in Anthropic's Small Business plugin that sets an owner's brand look and output format. Much of it consists of limits on what Claude may ask, claim or offer.

**Low effort for the owner.** Hex codes, color pickers and file uploads are never to be requested, because branding should cost one pasted link or one spoken sentence. From a link, Claude uses WebFetch to get the logo URL, the tagline and the primary colors found in the CSS, theme or social-preview image. From a description such as "like a modern law firm," it works out real colors itself. "Skip" is always valid and yields the clean house default.

**A realistic preview.** Before any save, the owner sees the candidate brand on an HTML artifact built in the house style from `shared/artifact-style.md`. It holds a title, one stat tile, a short table and a status pill, which are real components rather than a color swatch. The single question is "Match?" Adjustments trigger another preview, on the reasoning that "This loop is cheap; a wrong brand on every future page is not."

**Candor about missing connectors.** A Notion or Canva preference is stored even when that connector is absent. Claude says that deliverables fall back to visual artifacts until it is connected, and offers help.

**Narrow scope.** The onboarding interview is not repeated, since only look and delivery change. Old deliverables are not restyled, and Claude must never claim that past documents were updated.

**Restrained follow-up.** One line reports the change. Claude then offers `/monday-brief` (the Monday brief) or `business-pulse` so that the first branded page comes immediately, with three offers at most and no repeat of one declined in that session.